# Briefing: Workbook Conventions in the Initiating-Coverage Financial Model

**Subject.** Task 2 of the initiating-coverage skill, part of the equity-research plugin in Anthropic's anthropics/financial-services repository, has Claude deliver an Excel model (.xlsx). Its six essential tabs are the Revenue Model, Income Statement, Cash Flow Statement, Balance Sheet, Scenarios and DCF Inputs. The skill sets rules for how the cells in that model look and calculate.

**Color.** The skill describes its text-color scheme as the industry standard:

| Text color | Meaning |
|---|---|
| Blue | Hardcoded inputs that the user can change |
| Black | Formulas and calculations |
| Green | Links to other sheets |
| Red | Errors or flags, which should be resolved |

**Layout.** The formatting standards ask for professional borders and shading, clear section headers, and rows grouped so they can be collapsed. Key inputs and outputs get named ranges, meaning cells referred to by name. Units must be stated clearly, for instance $ thousands or $ millions. Formulas may not contain hardcoded numbers, with an exception for constants such as 12 months.

**Calculation.** Every number is meant to flow from the assumptions, so that changing a single assumption updates the entire model. Circular references are not allowed. Key cells use named ranges, formulas are kept simple and auditable, and complex calculations carry comments.

**What a reviewer looks for.** Under these rules, a growth rate typed inside a formula breaks the ban on hardcoded numbers and belongs in a blue input cell. A figure that the DCF Inputs tab pulls from another tab appears in green, and any red cell marks something still to be resolved.